**How do I see who belongs to a particular Workspace through the Claude API?**

*I manage an organization with several Workspaces and want a script that tells me who's in one of them. Is there an endpoint for that?*

Yes. The Claude API has an endpoint named List Workspace Members, which returns the members of a single Workspace. You call it with a GET request:

```
GET /v1/organizations/workspaces/{workspace_id}/members
```

Replace `{workspace_id}` with the ID of the Workspace you care about. Since the path names one Workspace, each call covers only that Workspace, so a script that reports on several of them makes a separate request for each ID. Results arrive in pages, with the members in the response's `data` array.